**Installing the offline Claude Desktop `.deb` with `apt install`**

`apt install` installs the offline Linux package of Claude Desktop on third-party (3P) from the folder that holds the `.deb`:

```bash
sudo apt install ./claude-desktop-offline.deb
```

If `apt` can't reach a mirror, it stops with `Failed to fetch`. Run this command instead:

```bash
sudo apt install --no-install-recommends ./claude-desktop-offline.deb
```

The second form skips the packages for tasks, the sandbox and SSH remote sessions. It also skips `gnome-keyring`, which the app needs to save sign-ins and encrypt saved keys unless the device has KDE Plasma. Install the skipped packages before people start work.